**Q: Developers keep adding their own readable paths to the Claude Code sandbox. Which managed setting stops that?**

The setting they're editing is `filesystem.allowRead` inside the `sandbox` object, which they can change in `~/.claude/settings.json` or with the `--settings` flag. To lock it against developer changes, set `filesystem.allowManagedReadPathsOnly` to `true` in your managed settings:

```json
{
  "sandbox": {
    "filesystem": { "allowManagedReadPathsOnly": true }
  }
}
```

The key covers `filesystem.allowRead`. Write paths are a different matter: developers can still add entries to `filesystem.allowWrite` on top of the ones you manage for Claude Code's Bash sandbox.